A bookkeeper can open dozens of spreadsheets that belong to different departments. Before she starts using an AI helper in one of them, she wants to know how far its reach extends.

In Claude for Google Workspace, a beta add-on for Google Docs, Sheets and Slides, Claude can read the file it is opened in, including any text, cells or slides she has selected. It can also read from connectors that her organization has enabled, which pull in context from other tools. Its access matches her existing Google sharing permissions, so it reaches only what she already can.

One permission matters especially for her. With Google's Sheets permission, Claude can also read, change and delete any spreadsheet she can open. That reach is wider than the single file on her screen and includes all those departmental spreadsheets.